**Q: Is `anthropic-version` required on the Create RBAC Group call?**

It's optional. The Claude API endpoint `POST /v1/organizations/rbac_groups`, which creates an RBAC Group in a Claude Enterprise tenant, accepts `anthropic-version` as an optional string header. When you do send it, it goes in as an ordinary request header, as in this curl call:

```bash
curl https://api.anthropic.com/v1/organizations/rbac_groups \
    -H 'Content-Type: application/json' \
    -H 'anthropic-version: 2026-10-21' \
    -H "Authorization: Bearer $ANTHROPIC_API_KEY" \
    -d '{
          "name": "Engineering"
        }'
```

Here the header carries the value `2026-10-21`. Keep in mind that the endpoint works only for Claude Enterprise organizations, whether or not the header is present.